**Once someone can bring Claude into meetings, I assume that includes calls with customers too?**

Meetings with people from outside have their own setting. Custom roles on Claude Enterprise plans include two meeting capabilities. Claude Meetings (beta) lets organization members with the role add Claude to their meetings, where it can take notes, create artifacts, and delegate tasks. The second capability, named Meetings with external guests, is what lets members with the role add Claude to meetings that have external guests.

For a team that should have Claude on customer calls, look for Meetings with external guests when you edit its role in Organization settings > Roles. Custom roles affect only members whose role is set to "Custom."